While testing a beekeeping app, a developer asks the agent to list its input folder and sees an ID-style name where he expected `hive_inspections.csv`. His Python code creates a Claude Managed Agents (beta) session like this, with `agent`, `environment` and the uploaded `file` defined earlier:

```python
session = client.beta.sessions.create(
    agent=agent.id,
    environment_id=environment.id,
    resources=[{"type": "file", "file_id": file.id}],
)
```

Nothing is broken. The entry has no `mount_path`, the optional field that sets a file's location in the sandbox. Without it, the file is placed at `/mnt/session/uploads/<file_id>`, so its ID serves as its name. Leaving the field out is allowed, though the uploaded file should have a descriptive name so that the agent can identify it. To get the name he expected, he adds `"mount_path": "/hive_inspections.csv"`, which puts the file at `/mnt/session/uploads/hive_inspections.csv`.